A security reviewer is handed a ticket claiming that a new confirmation screen "fixes" risky tool installs in the company's AI client. He needs to write down what can still go wrong. SEP-1024, the Final Model Context Protocol (MCP) proposal created 2025-07-22 that requires consent dialogs for one-click local MCP server installation, names three residual risks. The first is user override, where someone approves a malicious command despite the warning. The second is sophisticated obfuscation, where an advanced attacker crafts a command that appears legitimate. The third is implementation gaps, where an MCP client builds the controls incorrectly. For that last one, he can test that the dialog shows the untruncated command and that installation halts when consent is denied. SEP-1024 is preserved as accepted, so his review should rely on the current MCP specification for authoritative requirements.